An install of self-hosted Claude Managed Agents that dates from 0.15.0 or before doesn't have to adopt the newer Kubernetes object names. Those releases said `cma-onprem`, later ones say `cma-server`, and the old form can survive every upgrade if the server values file sets `earlierNames: true`. Don't extend the old name to everything, though. The namespace called `cma-server` and the image called `cma-server-image` aren't affected by that value.